**Q: Once I put a proxy in front of Claude Code with `ANTHROPIC_BASE_URL`, what context size does it assume for each model? Does everything fall back to 200K?**

It doesn't all fall back. With `ANTHROPIC_BASE_URL` set to an LLM gateway or another proxy, Claude Code gives each model it recognizes the same context window that model has on the Anthropic API.

Models that default to the 1 million token window (Fable models, Sonnet 5 and later, Haiku 5.5, and Opus 4.7 and later) get it with no `[1m]` variant. A model that reaches 1M only through its `[1m]` variant, such as Opus 4.6, runs at 200K without it. Claude Code can't detect a lower limit that the gateway or the server behind it enforces.